# Side by side: uploading a plugin and validating a marketplace

Two kinds of Plugins API request can carry files. An upload creates a plugin or a version in a Claude Enterprise organization. A marketplace validation checks marketplace content before it is connected. They are limited and retried differently.

| | Upload | Marketplace validation |
| --- | --- | --- |
| Rate-limit class | Write | Read |
| Extra limit | The organization's content-scan rate | 10 requests per minute across both endpoints, on top of the read limit |
| Largest request body | 200 MB | 32 MB |
| Status for a larger body | `413` | `413` |
| After `500`, `503` or a lost response | Might be stored, so check before resending | Safe to repeat |

Validation shares the read class with every `GET` endpoint. Uploads share the write class with changing the served version, deleting, setting or removing an installation setting, and updating a marketplace.

The last row matters most when writing retry logic. A `500` is an internal error. A `503` is usually a temporary failure, to be retried with backoff up to a limit of your own choosing, and only for a request that is safe to repeat. Validation qualifies, along with reads, served-version changes, and setting an installation setting or a marketplace default. Deleting a plugin or removing an installation setting is a third case: the repeat returns `404` when the first request worked, and that is success if the IDs are right.

Conflicts arrive as `409`, which has three meanings in this API: a name is taken, a conflicting upload is in progress, or a version's `content_scan` still reads `processing`.